The ~90% agreement benchmark is used when calibrating an LLM judge (a model that grades outputs) against human labels in a Claude Platform eval. It refers to clear-cut cases. A judge that lands well below it needs another iteration of its prompt, and until then its scores should not steer changes. The reported agreement figure is also what lets a cautious owner trust a judge-graded taste metric at all.